A Zoom integration that creates, updates or deletes users calls APIs tied to a write scope. The same holds for changing a user's status, settings, email, password or presence status, for bulk updating features for users, and for revoking a user's SSO token. In the classic OAuth scope list kept by the Zoom plugin for Claude (anthropics/knowledge-work-plugins), all of these APIs appear under the scope described as "View and manage your user information", named `user:write`.